An architect pays for a Claude subscription. Her brother, who has none, asks to borrow her login for a side project, and she is unsure what the plan is meant to cover.

Claude's subscription plans are Free, Pro, Max, Ultra, Team and Enterprise. They let subscribers authenticate using OAuth tokens or other methods, but a plan can only be used by subscribers, so her brother cannot use hers. The usage included in a plan is designed to support ordinary use of native Anthropic applications, meaning Anthropic's own apps. These include the Claude web, desktop and mobile applications and Claude Code. Her own daily work at claude.ai or in the desktop app is the kind of use that the plan's included usage is designed for.